An accountant for a token project scrolls through her exported counterparty list and finds an entry made almost entirely of zeros. It looks like a placeholder that should have been filtered out.

The entry is there by design. The `tres-export-3rd-party-contacts` skill, in the TRES Finance plugin for Claude Code, includes the zero address in its output if it appears among the unidentified addresses:

```
0x0000000000000000000000000000000000000000
```

The skill keeps it because the user may still want to label it as "Burn Address" or similar. The accountant can treat it like any other row on the workbook's "Contacts" tab: type a Contact Name, add a Contact Tag if she wants one, and upload the sheet to TRES with the contacts import skill. Entries with an empty or null `accountIdentifier`, by contrast, are skipped.